Sites can open already signed in within Claude Desktop's built-in browser if users bring over cookies from another browser. On Windows, Firefox is the only browser whose cookies can be imported; from a Chrome-based browser, the selected sites' saved data comes along too. After the user confirms on their computer and selects a browser and sites, Claude can act there under the user's sign-in, with the site policy and safety check unchanged. Claude Desktop on 3P (third-party deployments) permits this through the boolean `builtinBrowserDataImportEnabled` (since 20.12914.0). Disabling it removes nothing: cookies persist until expiry or until the user clears the browser's data.